# Design note: persistent memory for a Claude Code review subagent

**Goal.** A Claude Code subagent that reviews code should carry what it learns from one conversation into the next. The `memory` frontmatter field provides this by giving the subagent a directory that persists across conversations, where it accumulates preferences, corrections and project decisions.

```yaml
---
name: code-reviewer
description: Reviews code for quality and best practices
memory: user
---

You are a code reviewer. As you review code, update your agent memory with
the review preferences and corrections you're given.
```

**Scope.** The value determines where the directory lives and how far the knowledge reaches.

| Value | Directory | Fits when |
| :- | :- | :- |
| `user` | A folder named after the subagent in `~/.claude/agent-memory/` | Learnings apply to every project |
| `project` | `.claude/agent-memory/<name-of-agent>/` | Knowledge concerns one project and can be shared through version control |
| `local` | `.claude/agent-memory-local/<name-of-agent>/` | Knowledge concerns one project but should stay out of version control |

**Effect on the system prompt.** With memory on, the subagent's system prompt gains instructions for reading from and writing to the directory. It also gains the beginning of `MEMORY.md` from that directory: 200 lines or 25KB, whichever limit is reached first. The subagent is told to curate the file if it grows beyond that.

**Effect on tools.** Claude Code adds Read, Write and Edit to the subagent, and they aren't confined to the memory directory. Naming one in `disallowedTools` removes it.

**Dependency.** Subagent memory belongs to auto memory. Switching auto memory off, through the `autoMemoryEnabled` setting or `CLAUDE_CODE_DISABLE_AUTO_MEMORY`, neutralizes the field, and the subagent then launches with neither the memory instructions nor the memory tool access.